**Starting fresh with tunnel automation: which endpoint to build on**

Kofi is a contractor writing his first tool for managing a client's MCP tunnels. He found an old shell script that posts certificates to `/v1/organizations/tunnels/{tunnel_id}/certificates` and plans to copy it.

That Claude Admin API endpoint is deprecated. It is superseded by `/v1/tunnels` on the Claude API and will be removed after a migration window. Because Kofi's tool is a new integration, it should target `/v1/tunnels` from the start.

Two things differ from the old script besides the path. The beta header becomes:

```
anthropic-beta: mcp-tunnels-2026-06-22
```

The credential is a WIF token carrying the `workspace:manage_tunnels` scope. The old script's `mcp-tunnels-2026-05-19` header and `org:manage_tunnels` scope belong to the deprecated endpoint, where they keep existing integrations running during the migration window.